**Get RBAC Role (Claude API)**

Get RBAC Role is the Claude API organization endpoint that retrieves a single RBAC Role by its ID. Its method is `GET`, and its path carries the ID as a parameter:

```
GET /v1/organizations/rbac_roles/{rbac_role_id}
```

The placeholder `{rbac_role_id}` stands for the ID of the role being retrieved, and the caller replaces it with the actual value.